**Blocked channel patterns** is a Claude Tag list of Slack channel name patterns. Claude won't read or respond in a channel whose name matches an entry, even if someone invites it there, except in some Enterprise Grid setups. When Claude is added to a blocked channel or @-mentioned in one, it posts a notice that an admin has blocked it there and otherwise stays silent. In a Slack Connect channel, one shared with another company, it posts no notice.